**Managed settings on a CI runner**

Three Claude Code managed settings change how a deployment job on a CI runner has to be configured:

- `allowManagedHooksOnly`: the deployment hook must be defined in the managed settings.
- `allowManagedMcpServersOnly`: the deployment MCP servers must appear on the managed allowlist.
- `allowManagedPermissionRulesOnly`: Claude Code ignores `--allowedTools`, so every tool the job uses must be allowed in the managed settings.

These rules apply only when the runner carries managed settings with those options.